**In Legal Builder Hub, is the QA strictness setting also what decides whether skills get checked automatically before install?**

No, those are two separate sections of the Legal Builder Hub profile. QA strictness controls how aggressively `/skills-qa`, the hub's check on a candidate skill before install, flags issues. It has three levels (lenient, middle and strict) and also determines which failure-mode checks are on. Whether `/skills-qa` runs automatically before an install is set under skill install defaults, the section that also holds the install scope, which is either user or project. Both sections can be adjusted through `/legal-builder-hub:customize` in Anthropic's claude-for-legal plugin set.